**Q: Reviewing a teammate's Zoom Cobrowse SDK code. They wrote `await cobrowse.endSession();` with no session ID passed in. That's the documented form, isn't it?**

It is. The Cobrowse SDK API reference in the partner-built Zoom plugin, which lives in Anthropic's knowledge-work-plugins repository, describes `endSession()` as the method that ends the current session and shows exactly this call:

```javascript
await cobrowse.endSession();
```

The example passes no arguments and uses `await`. In it, `cobrowse` is the instance created with `new ZoomCobrowse(config)`. The method is the counterpart to `startSession()`, which starts a cobrowse session and is also awaited in the reference.